The reference for the root-cause-capa skill in Anthropic's Claude for Manufacturing plugin warns about D6, the Implement and verify discipline of the eight-part 8D report. D6 needs a real-world outcome, so drafting it in advance produces what the reference calls "a false record of verification." The reference adds that in an audit such an 8D is much worse than one that is simply incomplete.